**Controlling a plugin's display name and description**

To decide exactly what display name and description an uploaded plugin carries, set `displayName` and `description` in `plugin.json`, because that file takes precedence in the Plugins API for Claude Enterprise. Leave them unset, and a top-level `SKILL.md` whose frontmatter declares components under a key like `mcpServers` can supply them instead. In that case a long description is shortened to 500 characters, and the skill's `name`, shortened to 64 characters, ends up as the manifest's `displayName`.